"MCP tunnel" names two separate products. The one on Claude Platform, in research preview, ties a workspace to your private Model Context Protocol (MCP) servers so that Claude Managed Agents and the Messages API can call them. The one in Claude Enterprise makes such servers usable from claude.ai and is set up separately. Do not carry firewall rules or security assumptions from one to the other, since the Claude Enterprise tunnel has its own network requirements and its own security model.